Workspace and channel IDs that you saved from the Claude Tag API can later return `404`, either because the resource was removed or because it was given another ID. To get the current value, find a workspace in your list of workspaces, or find a channel by Slack's own IDs. One caution applies: if listing workspaces fails too, the saved ID might be perfectly valid, so keep it and fix that error first. The API is a beta for Claude Enterprise organizations.